The extracted skill directory is the only place from which the Claude API skill's eval report builders, `build-report.mjs` and `build-report-lite.mjs`, are run. A builder executes unattended in every round under the user's standing approval, so where it lives matters. Because the skill directory is outside the user's project, a write to it still goes through a permission prompt. A write in the current working directory could land silently.